An in-house attorney wants to attach her risk write-up to a ticket that a large engineering group can see. The document carries a legal header at the top, and she is unsure whether to leave it on, remove it everywhere, or keep two versions.

Anthropic's product-legal plugin, part of the claude-for-legal repository, addresses this in its feature-risk-assessment skill. Each assessment begins with a work-product header taken from the plugin's CLAUDE.md configuration. If the document will be shared with anyone outside the privileged loop, such as on a broadly-shared ticket, the skill tells Claude to drop that header only on the externally-facing copy. The privileged original keeps its header and stays in the matter file. In her case that means two versions: a header-free copy for the ticket and the untouched original filed with the matter.